Why does the order database never receive a query? A developer at a beekeeping supply store described an order-status function to Claude and expected the lookup to happen during the API call. The database logs stay empty.

A function declared in the `tools` parameter of the Claude Messages API is a client tool, and your own code executes it. Claude's response only asks for the call, through a `tool_use` content block. The application then takes three steps: it reads `name`, `id` and `input` from the block, runs the function in its code base that corresponds to that name, and continues the conversation in a new request that carries the result.

In Python with the `anthropic` SDK, where `handlers` is the store's own dictionary of functions:

```python
for block in response.content:
    if block.type == "tool_use":
        result = handlers[block.name](**block.input)
        call_id = block.id  # becomes tool_use_id in the tool_result
```